**Pairing session: two engineers attach an EFS bucket with the `ant` CLI**

Mei and Tomas are using the Admin API to attach an Amazon S3 bucket to a workspace. The bucket provides customer-owned storage for Sealed Safety Data under Enterprise Frontier Safeguards (EFS), which is in beta.

**Tomas:** I exported the `org:admin` access token as `ANTHROPIC_AUTH_TOKEN`. Ready?

**Mei:** Check your profile script first. It exports `ANTHROPIC_API_KEY` for another project. When both are set, `ant` sends the API key, and the SDKs do the same.

```bash
unset ANTHROPIC_API_KEY
```

**Tomas:** Done. Do I add headers? The cURL version sends `anthropic-version: 2026-10-21`, `anthropic-beta: efs-2026-10-01` and `authorization: Bearer` with the token on every request.

**Mei:** The CLI sends the credential and `anthropic-version` for you. The beta header depends on the request. On External Storage requests, which deal with Anthropic's record of our bucket, it goes out automatically.

**Tomas:** And the attach?

**Mei:** That's a workspace request that sets `inference_data_privacy`, so the CLI doesn't add it. Detach is the same. Put this on the command:

```bash
--beta efs-2026-10-01
```

**Tomas:** I ran an External Storage request after lunch and got a 401. It worked this morning.

**Mei:** The token is short-lived. Get a new one and export it again. You'd do the same after a 401 from cURL or an SDK.

**Tomas:** New token is in. Running the attach now.

**Mei:** Confirm the organization first. The first attach that succeeds ties this bucket to it, and we should treat that as permanent.